Chiara is building an internal dashboard where admins at her consultancy add labels for Claude projects. She needs to define a data type for whatever comes back after each addition.

Her backend calls the Add Project Tag Value endpoint of the Claude Admin API, in beta for eligible Claude Enterprise organizations. It returns a `BetaProjectTagValue` object, which represents one of a project tag key's listed values:

```json
{
  "archived_at": "2019-12-27T18:11:19.117Z",
  "created_at": "2019-12-27T18:11:19.117Z",
  "project_tag_key_id": "project_tag_key_id",
  "type": "project_tag_value",
  "value": "value"
}
```

The `type` is always `project_tag_value`, and `value` holds the text. The `project_tag_key_id` field names the owning tag key, with real IDs prefixed `tkey_`. Both timestamps are RFC 3339 datetimes. Chiara must make `archived_at` nullable, because it is `null` while the value is active and holds the time of archiving otherwise.